**`tools/call` in the Model Context Protocol**

`tools/call` is the method a Model Context Protocol (MCP) client uses to execute a tool on a server. It is a standard JSON-RPC 2.0 request, and its unique `id` correlates the request with its response. The `params` object holds `name`, `arguments` and `_meta`. A complete request in protocol version 2026-07-28:

```json
{
  "jsonrpc": "2.0",
  "id": 3,
  "method": "tools/call",
  "params": {
    "name": "weather_current",
    "arguments": {
      "location": "San Francisco",
      "units": "imperial"
    },
    "_meta": {
      "io.modelcontextprotocol/protocolVersion": "2026-07-28",
      "io.modelcontextprotocol/clientInfo": {
        "name": "example-client",
        "version": "1.0.0"
      },
      "io.modelcontextprotocol/clientCapabilities": {
        "elicitation": {}
      }
    }
  }
}
```